**Troubleshooting: the Anthropic Terraform provider stops after you sign in to another organization**

*Setup.* One configuration works as two identities on the Claude API. The extra identity has its own aliased provider block, and a module receives it through `providers` (a single resource would use `provider`):

```hcl
provider "anthropic" {
  organization_id = var.organization_id
}

provider "anthropic" {
  alias           = "research"
  organization_id = var.research_organization_id
  profile         = "research"
}

module "research" {
  source    = "./modules/research"
  providers = { anthropic = anthropic.research }
}
```

*Symptom.* You ran `ant auth login --profile research` to create the second profile. Now the provider reports an error before any plan or apply begins.

*Cause.* The first block sets no `profile`, so it takes what the environment offers. A login makes its profile the active one, which means the unaliased block now uses `research` too, unless an environment variable sits earlier in the credential lookup order. The `research` profile belongs to a different organization from the one in `var.organization_id`, and the provider halts on that mismatch.

*Fix.* Run `ant profile activate default` to switch back.

*Related case.* Configurations that combine organization resources with Claude Managed Agents resources depend on the active profile in the same way. Resources with no `provider` line use the unaliased block, which at a terminal follows the active profile, and that profile should be a workspace login. Activate `default` there as well. When no profile has that name, create it with `ant auth login --profile default`.